**Raising the token limit in Java? Reconsider how the response is delivered**

Before increasing `maxTokens` on `MessageCreateParams.builder()` to a large number, check whether the call is streamed. Without streaming, the Java application waits on a connection that may sit idle, and some networks cut such connections after a while. The result can be a failure or a timeout with nothing received from Anthropic. For that reason, users of the Anthropic Java SDK should avoid pairing a large `maxTokens` with a non-streaming call and should consider streaming for longer-running Claude API requests.